# Handoff checklist: platform team to application team for Claude API access on AKS

A platform team that prepares Entra Workload Identity on Azure Kubernetes Service (AKS) can use this list before handing the cluster to developers who call the Claude API through Workload Identity Federation. The items follow the setup order.

1. **Cluster features are on.** `az aks update` ran with `--enable-oidc-issuer` and `--enable-workload-identity`. The `azure-workload-identity` mutating webhook arrives with this update, so no one installs it separately. Only a non-AKS cluster needs it deployed by hand.
2. **A user-assigned managed identity exists.**
3. **The Kubernetes service account exists and is annotated** with the identity's client ID.
4. **The federated credential exists** on the managed identity.
5. **The pod is labeled and runs as that service account.**
6. **A sample Entra token has been decoded.**

Items 3 and 5 correspond to these manifests:

```yaml
apiVersion: v1
kind: ServiceAccount
metadata:
  name: claude-inference
  namespace: inference
  annotations:
    azure.workload.identity/client-id: <IDENTITY_CLIENT_ID>
---
apiVersion: v1
kind: Pod
metadata:
  name: inference-worker
  namespace: inference
  labels:
    azure.workload.identity/use: "true"
spec:
  serviceAccountName: claude-inference
  containers:
    - name: app
      image: your-registry/inference-worker:latest
```

With the label and the `serviceAccountName` in place, the webhook injects three variables into the pod: `AZURE_FEDERATED_TOKEN_FILE`, `AZURE_CLIENT_ID` and `AZURE_TENANT_ID`. The value of `AZURE_CLIENT_ID` comes from the annotation.

For item 6, work from inside a labeled pod and decode the Entra-issued token, not the projected file, because the Entra token is what the Anthropic federation rule evaluates. Expect `ver` to be `2.0`, `tid` to be the tenant ID, `aud` to be the Claude API audience's `<APP_ID>`, and `iss` to be `https://login.microsoftonline.com/<TENANT_ID>/v2.0`.